**Q: A Claude Messages API response stopped with `refusal`. What triggered that, and is there anything more specific I can log?**

A `stop_reason` of `"refusal"` means streaming classifiers intervened to handle a possible policy violation. For more detail, look at the response's `stop_details` field, which holds structured information about why model output stopped. It has three fields: `type` (always `"refusal"`), `category` (the policy category that triggered the refusal) and `explanation` (a human-readable description).

Expect nulls. `stop_details` itself is null when the `stop_reason` has no additional detail to report. Within the object, `category` is null when the refusal doesn't map to a named category, and `explanation` is null when none is available for the category.